**Security review item: how strong is `"read_only"` on a Claude Managed Agents memory store? Identical guarantee everywhere?**

The guarantee depends on where the session runs. Memory stores (public beta) are persistent text files that appear under `/mnt/memory/<store-name>/`, and `access: "read_only"` is enforced in two different ways:

- On a cloud sandbox, the mount itself is read-only at the filesystem level.
- On a self-hosted sandbox, the directory is a synced local copy. Enforcement comes from the worker's `write` and `edit` tools and from the upload path, not from the filesystem.

For your review, record the practical gap: on a self-hosted sandbox, an agent using `bash` can still alter the local copy of a read-only store.